`zoom-rest-api` is the skill that `zoom-general`, the routing reference in the partner-built Zoom plugin for Claude, selects when a user wants browser join links or needs to manage meeting resources. A Meeting SDK join implementation is listed as the wrong route for those requests. `zoom-general` also bounds the REST path: it is only for resource management, reporting or link distribution, unless the user explicitly requests a mixed architecture. The plugin is published in the `anthropics/knowledge-work-plugins` repository.